A freelance developer named Tomás has a voting page that works in an ordinary browser. Loaded inside Zoom, it needs to know about the meeting it is running in, and he doesn't know how a web page can ask the Zoom client for that.

In a Zoom App, a web application that runs in the Zoom client's embedded browser, the `@zoom/appssdk` SDK does this job. The architecture reference in the partner-built Zoom plugin, part of Anthropic's knowledge-work-plugins repository, calls the SDK the bridge between the frontend and the Zoom client, whose APIs cover the meeting, the user and the UI. The frontend imports the SDK and calls its methods:

```javascript
import zoomSdk from '@zoom/appssdk'
zoomSdk.config({...})
zoomSdk.getMeetingContext()
```

Tomás adds the import to his page, calls `zoomSdk.config({...})` with his configuration in place of the dots, and uses `zoomSdk.getMeetingContext()` for meeting information.